**What resolution options does Zoom's web Video SDK give me, and which one should I default to?**

The Zoom Video SDK for Web defines resolutions in the `VideoQuality` enum, which you import from `@zoom/videosdk`. It has five members, each with a numeric value:

```javascript
import { VideoQuality } from '@zoom/videosdk';

VideoQuality.Video_90P   // 0
VideoQuality.Video_180P  // 1
VideoQuality.Video_360P  // 2 (recommended for most cases)
VideoQuality.Video_720P  // 3
VideoQuality.Video_1080P // 4
```

The video-sdk/web skill in the Zoom plugin, a partner-built plugin in Anthropic's knowledge-work-plugins repository, recommends `Video_360P` (value 2) for most cases. Its rendering examples use that level, as in `stream.attachVideo(userId, VideoQuality.Video_360P)`, where `stream` is the media stream and `attachVideo()` returns a video element to append to the page.